Farid is building a client for a library catalogue server and has been hard-coding address patterns that a colleague sent him in chat. Each time the server adds a pattern, his list falls behind.

The Model Context Protocol (MCP), version 2026-07-28, lets the client ask the server directly. A resource template describes resources available on a server and includes a URI template for constructing resource URIs. To get the list of templates the server has, the client sends a `ListResourceTemplatesRequest`:

```
interface ListResourceTemplatesRequest {
  jsonrpc: "2.0";
  id: RequestId;
  params: PaginatedRequestParams;
  method: "resources/templates/list";
}
```

The method is `resources/templates/list`, `jsonrpc` is `"2.0"`, and `id` identifies the request. All four fields are required, including `params`, whose type is `PaginatedRequestParams`. Farid replaces his hard-coded list with this call.